An engineering manager at a robotics firm builds a report of coding-assistant sessions per team. Two groups that use Claude Code daily show nothing at all. One group signs in with a key created for developers, and the other routes its usage through the company's cloud provider.

Both gaps match the limits of the Claude Compliance API, the source of the report's session transcripts. Claude Code usage authenticated with a Claude Console Developer API key is excluded. Claude Code usage run through any cloud platform is excluded too. The session transcript endpoints, like the other content endpoints, serve only Claude Enterprise data.

Before debugging the export job, the manager should check how each team authenticates and where its Claude Code traffic runs. The report can then mark those two groups as outside Compliance API coverage, which is more accurate than showing them as inactive.